Tool helpers in the Anthropic TypeScript SDK serve two jobs in the Messages API of the Claude API: creating tools and running them. A tool's input can be described in either of two formats, a Zod schema or a JSON Schema. For Zod, the helper is `betaZodTool`, a beta helper as its name and import path show, and the file needs two imports:

```typescript
import { betaZodTool } from "@anthropic-ai/sdk/helpers/beta/zod";
import { z } from "zod";
```

The first line brings in the helper from the SDK package. The second brings in `z`, which builds the schema itself.